**Preventing shadow IT adoption of MCP servers**

Preventing shadow IT adoption without blocking innovation is the goal behind one of Anthropic's recommendations for managing Model Context Protocol (MCP) servers used with Claude Code. The organization approves servers in advance and lists them internally, attaching implementation guidelines, approved use cases and security assessments to every tool. Anthropic's guide "Scaling agentic coding across your organization" likens the result to an "app store" and names it a curated integration marketplace.